A volunteer coordinator at an animal shelter is preparing the shelter's first monthly newsletter in Poptin. Before anything goes out, he has to sign in, write the message, reuse a design a friend coded by hand, and work out who should receive it. He asks whether a single Claude plugin handles that groundwork.

According to its listing on the Claude marketplace, Email Campaigns - Automations.app covers these preparation tasks. It covers connecting to Poptin with OAuth and drafting newsletters and promotions. For design, it covers using saved templates or importing custom HTML, which fits the friend's hand-coded layout. For the audience, it covers previewing eligible subscribers, building reusable segments, and managing contact properties.

One condition applies to all of this work: the plugin is instruction-only, so the coordinator must connect Poptin separately.